A community theater's stage manager, who codes in Python on the side, wants the cue sheet that an agent wrote copied onto her laptop. She has the session object but can't tell which client calls fetch the file.

With Claude Managed Agents (beta), retrieval takes two Files API calls in two different namespaces. Listing uses `client.beta.files.list`, because filtering by `scope_id` (the session ID) requires the `managed-agents-2026-04-01` beta header. Downloading uses plain `client.files.download` with a file ID:

```python
files = client.beta.files.list(scope_id=session.id, betas=["managed-agents-2026-04-01"])
for file in files:
    print(file.id, file.filename)

if files.data:
    content = client.files.download(files.data[0].id)
    content.write_to_file("/tmp/output.txt")
```

The loop prints each file's ID and name, and the `if` guards against an empty list. Files sometimes appear a few seconds after the session goes idle, so an empty result calls for listing again after a short delay.